Windows Subsystem for Linux (WSL) gives Windows users a place to install `ant`, the CLI for signing in to the Claude API. Run the curl install command inside WSL:

```bash
curl -fsSL https://platform.claude.com/install/ant.sh | sh
```

If you then sign in with the CLI inside WSL, run your code there too, so that it finds your sign-in.